**How to find the organization rate limits that apply to one Claude model**

A gateway that routes traffic to Claude Opus 5.6 needs the limits for that model and little else. The Rate Limits API on Claude Platform handles this with the `model` query parameter.

1. Set `ANTHROPIC_API_KEY` to an Admin API key, which the Python SDK's default client picks up.
2. Call the organization list method with a model ID or an alias. Either form works.

```python
import anthropic

client = anthropic.Anthropic()

rate_limits = client.organization.rate_limits.list(model="claude-opus-5-6")
for entry in rate_limits:
    print(entry.group.type, entry.models)
    for limit in entry.limits:
        print(limit.type, limit.value)
```

3. Read the result. Only the entry containing the requested model comes back. An entry stands for a rate limit group, a set of limits that several model versions share.
4. Check membership in `models` and disregard the label. In Anthropic's sample data, `claude-opus-5-6` sits in a group whose `display_name` is "Claude Opus 5.5", next to `claude-opus-5-5`. The label never mentions version 5.6, yet both models draw on the same limits.
5. Handle a miss. A string that belongs to no group produces a 404 error, not an empty list. Every model that your organization can access does match its group, so after a 404 check the spelling of the string and whether the organization has access to that model.

This filter exists only on `/v1/organizations/rate_limits`. The per-workspace endpoint, `/v1/organizations/workspaces/{workspace_id}/rate_limits`, does not accept `model`. For a workspace, list its entries and search each `models` list in your own code.